**When I send more tool results in an async tool loop, do they go in a new message or the old one?**

*I run slow tools in the background with the Claude Messages API, and results trickle in. Do I always append another user message?*

It depends on the last message in your history. If a response from Claude follows the last batch of `tool_result` blocks, add a new `user` message for the new results.

If no response follows that batch, put the new results into the same `user` message. When that message already holds a result for the same call, the newer one replaces it. For example, a final result for a `tool_use_id` replaces its earlier `"status": "running"` result, which only said that the work had started.